An architect at a travel booking company is asked why the team's Model Context Protocol (MCP) servers could not simply answer each call as it arrived, and what the protocol's maintainers decided to do about it. He needs a short, accurate answer for a design review.

He can cite SEP-2575, "Make MCP Stateless", created on 2025-06-18 and now Final. It proposed making stateless MCP the default. The concrete step was to remove the initialization handshake, the opening exchange that established state, and to put discrete, stateless alternatives in its place. With that change each request can be processed independently, server-side logic gets simpler, and robust, scalable deployments become possible. The SEP records the design as accepted; the review should take binding requirements from the current MCP specification and its changelog.